**Why a COMPLETED line is not a new test of equivalence**

A status line like COMPLETED recurs by its nature, so it earns a newly invented input no credit. What makes such an input count is an output with content in it that matches none of the outputs from development. The cases built from these inputs are compared between legacy and modernized code, with the result going to `FRESH_EQUIVALENCE.json`:

```
python3 "${CLAUDE_PLUGIN_ROOT}/scripts/compare.py" analysis/$system/equivalence/fresh-cases.json --out analysis/$system/equivalence/FRESH_EQUIVALENCE.json
```

Both the counting rule and the `compare.py` call are part of the fresh-input check in `/code-modernization:modernize-verify`, a command of the Code Modernization plugin.